**The three levels of customizing Claude Cowork**

Claude Cowork runs full tasks across a person's files and tools. Customization is done once, and every later task begins with the person's systems connected and the team's process already in place. It has three levels.

*Level 1: context and tools.* This level has two parts, connectors and Instructions. A connector plugs Claude into a system where work already lives, such as Slack, Salesforce, Microsoft 365, Jira or a company's internal tools. The link supplies the context for understanding a task and the ability to act on it: with a connector enabled, Claude reads data and also writes back, for example by updating a ticket, drafting a reply, posting to a channel or saving a file. Instructions are standing rules about how Claude should work, covering tone, formatting, which sources to check first and which conventions to follow. A user writes them at two levels, Instructions for Claude and Project instructions, and the organization may add Organization instructions as a third.

*Level 2: capturing a process.* Skills are instruction files that let Claude complete a specific task in a repeatable way. They hold one person's best practices or a team's expertise. A skill runs when the user names it as /skill-name, or when the user describes the task in plain language and Claude recognizes that the skill applies and loads it.

*Level 3: bundling and sharing.* A plugin packages skills together with connectors so that teammates have what they need to get started. Admins use plugins to distribute the organization's standard set across roles. A user can also ask Claude to find plugins for their role, or to bundle their own connectors and skills into a custom plugin for the team.